**`references/workflows.md` and `references/output-patterns.md`**

These two files are the design-pattern guides that the skill-creator skill, in Anthropic's financial-services repository, points to during Step 4, editing a skill. `references/workflows.md` is for multi-step processes and covers sequential workflows and conditional logic. `references/output-patterns.md` is for specific output formats or quality standards and covers template and example patterns. The skill-creator skill says both contain established best practices for effective skill design and are consulted according to the needs of the skill being built.